Suppose a user in a Slack channel lets Claude Tag handle a task with that user's own permissions, and a coworker then asks Claude for something in the same thread. The coworker's request gets only the channel's access. The user's tools serve that user's tasks alone, require the user's consent first, and leave a record under the user's name. This is how Claude Tag treats personal connectors in a channel.